**Undoing a bad save of a skill or plugin on 3P**

A save that breaks a skill or an uploaded plugin can be undone in Claude Desktop on third-party (3P), starting with version 20.10192.0, because the replaced copy stays on the device. The history holds at most 20 versions for each item and shrinks once those versions exceed 1 GB, a limit that was 200 MB before 20.24353.0. No history survives if the user deletes the skill or plugin. To go back, the user opens its **Files** tab and uses **Roll back**.